# Questions and answers: Zoom meeting events in the Zoom plugin's guide

These answers cover the guide "Retrieve Meeting Details and Subscribe to Events" in the Zoom plugin for Claude, part of the `anthropics/knowledge-work-plugins` repository.

**Which events does the webhook example handle?**
Its `switch` statement has four cases, and they run only for meetings whose IDs are in `trackedMeetings`, the server's Set of followed meetings. The cases are `meeting.started`, `meeting.ended`, `meeting.participant_joined` and `meeting.participant_left`.

**What is each case for?**
The joined and left cases are placeholders for tracking attendance and updating it. The ended case deletes the meeting from `trackedMeetings`. The started case logs the meeting's topic and leaves room for start handling.

**Where is the data inside a webhook request?**
The body splits into an event name and a payload:

```javascript
const { event, payload } = req.body;
```

A meeting's topic sits at `payload.object.topic`. The name of someone entering or leaving sits at `payload.object.participant.user_name`.

**What if webhooks are too slow for a live dashboard?**
The guide points to its Pattern 2, REST API + WebSockets, for server-side low-latency events. It lists real-time dashboards and live monitoring as uses, along with any case where latency must be lower than webhooks offer.

**Are there other reasons to pick Pattern 2?**
The guide gives two more: a need for bidirectional communication, and security-sensitive industries, since the pattern needs no exposed endpoint. The plugin skills involved are `zoom-rest-api` first and `zoom-websockets` second.